An appliance-repair app wants to start using uploaded manuals through the Files API. Its Claude Sonnet 5.5 deployment in Microsoft Foundry is Hosted on Azure, where such requests return `400 Bad Request` by design. The developer searches for a way to move the running app to the other setup without cutting off technicians in the field.

The Files API is available for deployments that are Hosted on Anthropic, and Claude Sonnet 5.5 is offered with both hosting options. Moving between Hosted on Azure and Hosted on Anthropic, in either direction, takes three steps:

1. Create a new deployment of the model's other hosting version, in the same Foundry resource or a new one.
2. Update the application to send the new deployment name in the `model` parameter.
3. Delete the old deployment once traffic has moved.

A new resource also requires updating the app's endpoint and credentials.